**Q: We have no eval yet, but I'd like to try a few Claude model and effort combinations before touching caching or batching. Reasonable?**

Without an eval, leave the model until last. Model choice constrains the intelligence ceiling, so it comes after every lever that leaves the ceiling alone, such as prompt caching, input and output token hygiene, and batch processing.

The exception is an eval-driven hillclimb loop, where you make one change at a time, measure against the eval, and keep or revert. Exploring model and effort combinations early makes sense there, because the eval can detect the case where a stronger model at lower effort is the cheaper option. With no eval that case is invisible, and a model swap remains the riskiest change you can make.